**We close soon and I'm drafting the first month. What does Anthropic's value-creation-plan skill say should happen right after closing?**

The `value-creation-plan` skill in the anthropics/financial-services repository splits its 100-day post-close plan into three phases and calls Days 1-30 "Stabilize & Assess". That phase has five priorities. One is management alignment and retention, which includes signing employment agreements and setting compensation. Another is quick wins: pricing, obvious cost cuts and other low-hanging fruit. The remaining three are a detailed operational assessment by function, a customer communication plan, and setting up reporting and KPI (key performance indicator) dashboards.